Branch protection, as Claude Code's Code Review defines it when choosing how to read `REVIEW.md`, depends on which branch is in question. The default branch counts as protected with either a classic branch protection rule or a ruleset. Any other branch counts as protected only through a ruleset. In both cases the ruleset has to turn on **Restrict updates** or a qualifying **Require a pull request before merging** rule.